**Speed and scale, with a person in charge**

Speed and scale are what an AI system brings to a piece of work. Judgment, creativity and oversight are what the person using it brings. Neither set replaces the other in the strongest uses of the technology, which put the two side by side. That combination of human and AI strengths marks the best applications of generative AI, including large language models like Claude.